**Local sessions fail with "newer than the maximum version allowed by your organization"**

*The error details in my Claude Desktop Code tab say Claude Code is too new for my org. I never installed anything. Can I fix this myself?*

This one goes to your administrator. In local sessions, Claude Desktop runs its own copy of Claude Code, which the app downloads and updates. Your organization has set a version ceiling with the `requiredMaximumVersion` setting, and when Desktop's copy is newer than that limit, local sessions fail with the message you're seeing in the error details.

Ask your administrator to do one of two things: raise `requiredMaximumVersion` to at least the Claude Code version named in the message, or remove the limit.